**What happens when some subscribers never connect**

If an MCP server refuses a few of the sessions in an MCP Inspector fan-out test, or rejects their subscriptions, the test does not stop. It proceeds with the sessions that worked and reports the others under `failed`. Before starting, check that the server uses HTTP or SSE if several subscribers are wanted, and that credentials are already stored, since extra sessions use nothing else. Remove `--load-warmup`, `--load-open-loop`, `--load-churn`, `--load-connections` and any stepped load from the command as well, because none of them works alongside `--load-subscribe`.